**Q: When would I choose WebSockets over webhooks for Zoom meeting events?**

The Zoom plugin's guide "Retrieve Meeting Details and Subscribe to Events" (anthropics/knowledge-work-plugins, `partner-built/zoom-plugin`) covers this as Pattern 2, REST API + WebSockets, for server-side low-latency events. It recommends the pattern in four situations: when lower latency than webhooks is required, in security-sensitive industries since there is no exposed endpoint, when bidirectional communication is needed, and for real-time dashboards and live monitoring.

Two of the plugin's skills are used in order for this pattern: `zoom-rest-api` first, then `zoom-websockets`.